# Who changed the history? Sorting edits by author in Claude API preserved thinking

When a `thinking` block is replayed to the Claude API, the prefix check verifies that the conversation before it is unchanged. A useful way to reason about a given change is to ask who made it and why.

**The API made it.** Server-side compaction, context editing, thinking clearing and text that the API injects all alter what happens after the request arrives. The check looks at the request in the form the client sent, so none of them registers as an edit.

**The platform asks the client to make it.** A turn can hold a `fallback` block, which belongs to the refusals and fallback feature. When the conversation continues, the client leaves out the `thinking`, `redacted_thinking`, client-side `tool_use` and unpaired `server_tool_use` blocks that precede the final `fallback` block. It does this from the first time the turn is sent back, and the `fallback` block keeps the position where it appeared. Preserved thinking is compatible with this omission. The Refusals and fallback documentation carries the full list of blocks.

**The client added something and then left it alone.** A `role: "system"` message inserted mid-conversation is safe on later requests while it remains in place and is repeated word for word. Cleared turn-scoped messages follow the same rule.

**The client reversed an earlier removal.** This one is a real break. A client may leave out its oldest thinking blocks, but returning a removed block to the history invalidates whichever thinking blocks were generated during its absence. Server-side thinking clearing and a client's remove-then-restore cycle can look alike in a design document, and only the second harms the check.